**Four jobs that come with skipping the tool runner**

A moving company already drives the Claude API with homegrown loop code and wants to keep it while adding web quote lookups and a desktop dispatch board. The browser and computer toolsets, in beta in the Python and TypeScript SDKs, work without the SDK's tool runner, but the custom loop then takes over its duties:

1. Read each call's `toolset_name` and find the instance whose `toolset_name` (TypeScript: `toolsetName`) has the same value, `browser` or `computer`.
2. Answer the call through that instance's `tool_result` (TypeScript: `toolResult`).
3. Within each turn, record failures separately for each toolset, so that a failed dispatch-board call skips only later computer calls.
4. Reply to a skipped call with the text of its own toolset. The browser and the computer each have their own.